**After the graph traversal, what makes the Claude Managed Agents fraud example flag an account network as suspicious?**

The Python function `summarize_ring` in the MongoDB Atlas cookbook reads the `chain` of transactions that `$graphLookup` produced and returns five fields:

- `network_size`: the number of entries in the chain.
- `unique_accounts`: how many distinct sender and recipient accounts appear.
- `circular_flow`: true when any recipient is the seed account, the one you started from.
- `layering`: true when 5 or more transfers have an amount under 1000.
- `suspicious_patterns`: the overall flag.

The flag is computed this way:

```python
"suspicious_patterns": circular_flow or layering or network_size >= 3
```

One condition is enough. A chain of three transactions is flagged even when there is no circular flow and no layering.